**Should I hang on to `tls.key` after making the dispatcher certificate for self-hosted Claude Managed Agents? And why does the cert get loaded twice?**

Delete it: the install removes the local `tls.key` once both objects exist. The dispatcher, which gives each session its sandbox pod, serves the certificate, and the sandboxes trust it. In the namespace `cma`, it goes into the TLS Secret `cma-dispatcher-tls` with its key, and into the ConfigMap `cma-dispatcher-ca` as `ca.crt`.

You generate it under `umask 077` with `openssl req -x509`, as an EC P-384 certificate valid for 825 days, for `cma-dispatcher.cma.svc` and `cma-dispatcher.cma.svc.cluster.local`. Then load it:

```bash
kubectl -n cma create secret tls cma-dispatcher-tls --cert=tls.crt --key=tls.key --dry-run=client -o yaml | kubectl apply -f - &&
kubectl -n cma create configmap cma-dispatcher-ca --from-file=ca.crt=tls.crt --dry-run=client -o yaml | kubectl apply -f - && rm -f tls.key
```